A developer building a newsletter digest app wants each summary to show which page it came from and when that page was read. Her first plan was to log timestamps in her own code, but Claude does the reading on Anthropic's side, so her clock only sees the whole request.

The web fetch tool in the Claude Messages API retrieves full content from a URL and already reports this information. A successful fetch appears in the response as a `web_fetch_tool_result` block carrying a `tool_use_id`. Its `content` has type `web_fetch_result` and three fields: `url` is the address fetched, `content` is a document block holding the fetched material, and `retrieved_at` is the retrieval timestamp.

```json
{
  "type": "web_fetch_tool_result",
  "tool_use_id": "srvtoolu_01234567890abcdef",
  "content": {
    "type": "web_fetch_result",
    "url": "https://example.com/article",
    "content": {
      "type": "document",
      "source": {
        "type": "text",
        "media_type": "text/plain",
        "data": "Full text content of the article..."
      },
      "title": "Article Title",
      "citations": { "enabled": true }
    },
    "retrieved_at": "2025-08-25T10:30:00Z"
  }
}
```

She can display `url` and `retrieved_at` beside each summary.